**Glossary: portal labels for Claude deployments in Microsoft Foundry**

A deployment is a Claude model instance that you call through the API. These are the labels you meet while creating one and reading its details.

**New Foundry.** The toggle that selects the portal layout. When it is on, you are in the new portal; when it is off, you are in the classic one.

**Discover > Models.** The model catalog in the new portal. A Claude model has a single entry here, even if it supports both hosting options.

**Custom settings.** The choice under **Deploy** on a model card that opens the deployment settings pane.

**Default settings.** The other choice under **Deploy**. For a model available in both hosting options, it automatically configures the deployment as Hosted on Azure.

**Deployment name.** The value that API requests pass in `model`. It starts as the model ID, accepts a custom value, and cannot be changed after creation.

**Model version.** The dropdown inside **Model version settings** that decides the hosting option. Select the version whose label shows the option you want, Hosted on Azure or Hosted on Anthropic.

**Region scope.** Either **Global** or, for deployments hosted on Azure only, **Data Zone**. The latter creates a US Data Zone Standard deployment, with inference kept within the United States.

**Target URI and Key.** The endpoint URL and the API key. In the new portal, both are on the deployment's **Details** tab, reached through **Build > Models**.

**Model catalog and Models + endpoints.** The classic portal's equivalents. You find and deploy a model from **Model catalog**, and you view deployments and endpoint details in **Models + endpoints** under **My assets**.